**What are the `Of` fields on a response union in the Anthropic Go SDK?**

*I know request unions use an `Of` field for each variant. Does an `Of` field on a response struct work the same way?*

The layout differs between the two directions. A union is a value that can be one of several variants. In requests, the Anthropic Go SDK gives each variant its own `Of` field. In responses, it flattens the properties of all the object variants into a single struct, and the `Of` prefix marks the primitive values.

When a response union can contain primitives, those fields appear in the same struct next to the object properties. You can recognize them by two signs: the name begins with `Of`, and the struct tag has the form `json:"...,inline"`.